Released versions of the Model Context Protocol (MCP) specification and its versioned guides are kept in dated folders of the specification repository, which is why a correction is not made in them. A contributor preparing a branch works in a draft folder and picks it by what is being corrected. For a versioned guide the path is `docs/docs/draft/`, and for the specification text it is `docs/specification/draft/`.